Each training run on a machine learning platform rents GPUs by the hour. A developer reviewing invoices finds one dataset trained twice in the same conversation: the first run's metrics had been delivered, and Claude launched the training tool again anyway.

The training tool is used as an async tool on the Claude API. Its call is answered at once with a running result, and the metrics follow as a late result. In rare cases, Claude calls the same tool again and doesn't use that late result.

When a second run would cost money or change something, make a repeat call safe inside the tool's own code. For this platform, the handler can look up whether the same training request already exists. If the job is still running, it returns that job. If the job has finished, it returns the stored result. In neither case does it start the work again.